**Is there a pattern to the beta class names for batches, or do I memorize them?** *Some classes in the Claude Java SDK say `Beta` and some don't, even though I'm using the beta batches client throughout.*

There's a pattern, and it splits by role. Params classes, which you build and pass in, keep their names and differ only by package. Result classes, which come back from the Message Batches API, gain a `Beta` prefix.

| Role | `client.messages().batches()` | `client.beta().messages().batches()` |
|---|---|---|
| Params | `BatchCreateParams` | `BatchCreateParams` |
| Params | `BatchResultsParams` | `BatchResultsParams` |
| Result | `MessageBatch` | `BetaMessageBatch` |
| Result | `MessageBatchIndividualResponse` | `BetaMessageBatchIndividualResponse` |

For the two params classes on the beta path, import from `com.anthropic.models.beta.messages.batches`, since the name alone doesn't show which version a file has.